**Q: I only get 100 rows back from the connector usage endpoint, and `page=2` isn't what it wants. How does paging work?**

The Claude API's beta Get Connector Usage endpoint (Claude Enterprise plan, `read:analytics` key) uses cursors rather than page numbers. `limit` sets the number of results per page, from 1 to 1000, and defaults to 100, which explains your row count. `page` takes an opaque cursor copied from the previous response's `next_page` field:

```
GET /v1/organizations/analytics/connectors?date=2026-03-10&limit=1000
GET /v1/organizations/analytics/connectors?date=2026-03-10&limit=1000&page={next_page}
```

Replace `{next_page}` with the value you received, unchanged. Responses broken out with `group_by[]` paginate the same way.